**A few answers in my Claude eval stop mid-sentence because they ran into the output cap. They're incomplete, so I've been marking them wrong. Should I drop them from the file instead?**

Neither approach is right. These attempts did produce output, so they keep their result rows, but they need a label. Every row that produced output should carry `stop_reason`, the field reporting why the response ended. When the response hit `max_tokens`, the row should also carry `status: truncated`.

With that label, a clipped answer is counted and shown in the results, but it is not averaged in as wrong. You can see how many responses were cut off, and the score doesn't treat the token cap as a model mistake.